`path_pattern_count` reports the number of path patterns on a Claude Tag domain entry, and the rule events `ccr_agent_proxy_rule_created` and `ccr_agent_proxy_rule_updated` never hold the patterns' text. As a result, comparing two Activity Feed events with the same `rule_id` doesn't expose an edit to a pattern's wording. The current text comes from reading the domain entry. Changes made in claude.ai follow the same rule as changes made with the Claude Tag API, a beta available to Claude Enterprise organizations only.